Pre-launch testing of a voice agent on the Vapi platform involves simulations, personalities, scenarios, suites and runs, and each has named tools available to Claude. Simulations have `create_simulation` and `list_simulations`. Personalities have `create_simulation_personality` and `list_simulation_personalities`. Scenarios have `create_simulation_scenario` and `list_simulation_scenarios`, while suites have `create_simulation_suite` and `list_simulation_suites`. Runs are covered by `list_simulation_runs`, `get_simulation_run` and `get_simulation_run_item`. All of these appear in the tool list of the Vapi MCP connector.